In the unified Claude experience for Claude Enterprise, chat and Cowork are one Claude across web, desktop, and mobile. Team members no longer have to decide between chat and Cowork before they start working with Claude. A single conversation can hold a quick question or a full project handed over to Claude. Anthropic made this generally available to Enterprise plans on October 23, 2026.